An empty `error.details.error_code` on a 400 from the Admin API, for a request about an admin, points first to the credential and the sending address. An `ant` CLI sign-in token works only for an admin and, with IP allowlisting on, only from a listed address. A federation rule token can't manage admins. An API key needs the exception for API keys, plus an admin as linked account for personal or service account keys. If all conditions are met, the Claude Console organization might not support managing admins through the API; try the Claude Console.